Cursor grew from 15 people to 700 in two years, co-founder Michael Truell said in his Q&A with Anthropic. His words were: "Two years ago, we were 15 people in a room, and now we're 700 people and serve over 60% of the Fortune 500." Truell called it a great time to be working on a company, because a whole new set of companies with "different business physics" had been made possible.